**Chat panel works in VS Code, but `~/.local/bin/claude` is missing**

Someone can use Claude Code in the VS Code chat panel and still have no `~/.local/bin/claude` file. That happens when the extension is the only thing installed: the CLI copy serving the panel is bundled privately in the extension's directory and never joins PATH, the list of folders a shell searches for programs. Terminal use of `claude` calls for the standalone install of Claude Code, which is separate from the Claude Code VS Code extension.